Anthropic Sandbox Runtime (srt) had an exit-status bug on Linux when `binShell` was zsh. Up to v0.0.77, a failing command in a wrap that restricts the network could report status 0. The wrapper's cleanup trap ended with a bare `exit`, and zsh resolves that to the status of the trap's last command. From the first release after v0.0.77, the wrap reports the wrapped command's own exit status. Neither bash, which is the default, nor dash was affected.